Ngozi built a Go dashboard that inventories her university's Anthropic organization. Her helper function accepts `*pagination.PageCursor` results and works for telemetry destination workspaces and project tag keys. When she fed it the list of registered callback addresses, the build failed on the argument type.

The list comes from `client.Beta.Organization.Webhooks.List`, a beta method in the Anthropic Go SDK that calls GET /v1/organizations/webhooks to fetch organization webhook endpoints:

```go
var params anthropic.BetaOrganizationWebhookListParams
page, err := client.Beta.Organization.Webhooks.List(ctx, params)
```

Its result is `*pagination.Page[anthropic.BetaOrganizationWebhookEndpoint]`. `pagination.Page` and `pagination.PageCursor` are two different page types in the SDK. `client.Beta.Organization.TelemetryDestinations.Workspaces.List` and `client.Beta.Organization.Apps.ProjectTagKeys.List` return `PageCursor`, whereas the webhook list returns `Page`. Ngozi fixes the build by writing a second helper that accepts `*pagination.Page`.